`items.tools.mcp_toolset.default_config` is a read-only nested object in the `anthropic_beta_agents` data source of the Anthropic Terraform provider (`anthropics/anthropic`), which is in public beta. It holds the resolved default configuration for all tools from an MCP server. Two read-only attributes sit inside it: `enabled`, a Boolean, and `permission_policy`, a nested object described as the "Permission policy for tool execution." Alongside it, `mcp_toolset` also exposes `configs` and `mcp_server_name`.

```
items.tools.mcp_toolset.default_config
  enabled            (Boolean)
  permission_policy  (Attributes)
```